**Exercise: sorting Messages API requests by their async tools data terms**

Async tools let a conversation continue while a custom tool works for minutes. An application uses them by putting the wait tool in the request's `tools` and by replying to a tool call with a `tool_result` block that has `status` set to `"running"`. That block is called a running result, and it leaves the call open. The wait tool is the one Claude calls when it needs a result before it can do or say more.

Those same two ingredients mark the `/v1/messages` requests that the feature's data handling terms cover. For each case below, work out what applies before you read the answer.

**Case A.** The request includes the wait tool, carries no running result yet, and uses no message thread.

*Answer:* The wait tool brings it under the async tools terms. It's eligible for zero data retention (ZDR), with restrictions for Covered Models, and it's not eligible for HIPAA.

**Case B.** Later in the same conversation, a request answers a test-run call with `status: "running"`. There is still no message thread.

*Answer:* The statuses match case A. An open call doesn't create a stored record from the feature, because without a message thread async tools add no storage of their own. Your application is the party that keeps track of running calls.

**Case C.** The same exchange happens on a message thread.

*Answer:* Message threads aren't ZDR eligible. The thread's own retention governs the entire conversation, and the calls that are still running are part of it. The HIPAA status stays at not eligible.